**Your channel, but no API ID**

A Slack channel can belong to your organization and still have no ID in the Claude Tag API (beta, Claude Enterprise only). Belonging follows from an active workspace connection, made in claude.ai by an organization owner. An ID, and an entry in the API's lists, follow from a settings record that Claude Tag keeps. The same split applies to workspaces. A channel or workspace that lacks the record is owned but not "set up", which is the API's term for having one.